The build for a restaurant ordering kiosk's tooling fails after a developer flips on one more launch option by writing `anthropic.Bool(true)`, the way he did for a web tool's `Enabled` field. The option is async tools, a setting on a Managed Agents session on Claude Platform, and in the Go SDK it is a union type rather than a boolean.

To enable async tools, set `AsyncTools` in `anthropic.BetaSessionNewParams` to an `anthropic.BetaManagedAgentsSessionAsyncToolsParamsUnion` whose `OfEnabled` points at an empty struct. Choosing that variant is what turns the setting on.

```go
session, err := client.Beta.Sessions.New(ctx, anthropic.BetaSessionNewParams{
    Agent:         anthropic.BetaSessionNewParamsAgentUnion{OfString: anthropic.String(agent.ID)},
    EnvironmentID: environment.ID,
    AsyncTools: anthropic.BetaManagedAgentsSessionAsyncToolsParamsUnion{
        OfEnabled: &anthropic.BetaManagedAgentsSessionAsyncToolsEnabledParams{},
    },
})
```

The field goes in the call that starts the session, next to the IDs of the existing agent and environment.